**Knowing which messages were pending at an interrupt**

After calling `interrupt()` in the TypeScript Agent SDK, an application may need to know which messages were waiting when the interrupt arrived. The call can resolve with an `SDKControlInterruptResponse`, a receipt that lists them. Before depending on that receipt, confirm that the Claude Code CLI implements it: the init message (`SDKSystemMessage`) should have `interrupt_receipt_v1` in its `capabilities` array, a field sent by Claude Code v2.1.205 and newer.

```typescript
import { query } from "@anthropic-ai/claude-agent-sdk";

for await (const message of query({ prompt: "Hello" })) {
  if (message.type === "system" && message.subtype === "init") {
    console.log(message.capabilities?.includes("interrupt_receipt_v1"));
  }
}
```